How much does a planning step contribute on its own? One team answered by running an identical task both ways, with planning included and with it left out. Three measurements of the resulting code were available as well: whether it functioned, whether extra scope had crept in, and the number of tokens consumed. These checks were part of the eval harness that CodeRabbit built for its Claude-based planning system, as Anthropic described on May 27, 2026.